An architect's project-archive tool keeps a table of IDs, such as `file_abc123`, for files on Claude Platform. Its developer expects fetching one in Java to produce a parsed object like a message does, and is hunting for a class to deserialize it into.

There is no JSON model to look for in this case. The Anthropic Java SDK's `client.files().download(...)` method accepts the file ID and returns a binary response of type `HttpResponse`. The SDK uses this type for API responses that aren't necessarily parsed as JSON.

```java
import com.anthropic.core.http.HttpResponse;

HttpResponse response = client.files().download("file_abc123");
```

The import matters: this `HttpResponse` belongs to the `com.anthropic.core.http` package. The archive tool gets at the file's content by calling `response.body()`, and can then copy it to disk or pass it on to an output stream.